The developer of a podcast show-notes tool wanted Claude running on Anthropic's infrastructure, clicked through the quickest deploy path in the new Foundry portal, and ended up with an Azure-hosted deployment. The cause was **Default settings**. In Claude in Microsoft Foundry, that choice automatically configures the deployment as Hosted on Azure whenever the model is available in both hosting options, Hosted on Azure and Hosted on Anthropic.

Hosting is determined by the **Model version** setting. To pick it deliberately, select **Deploy** on the model card and then **Custom settings**. Expand **Model version settings**, open the **Model version** dropdown menu, and choose the version labeled with the hosting option you want. For the show-notes tool, that is the version labeled for Anthropic hosting. The catalog shows a single entry per model, so it has no separate listing for each hosting option.